**Missing keys versus unknown keys in computer toolset configuration**

Leaving a tool out of the configuration for `computer_toolset_20260801` in Claude's beta Messages API is allowed: that tool keeps its defaults. Adding a key that names no member tool is a different matter, and it gets rejected. The reason given is that "the field set is this toolset version's complete member set," and all of those members, such as `scroll` or `screenshot`, are accepted as keys. These rules govern the `BetaComputerToolsetConfigs` object.